**Which `require` goes at the top of a Ruby script that uploads a disk file to Claude?**

Add `require "pathname"`, which loads `Pathname` from Ruby's standard library. Put it ahead of the call to `client.files.upload`, the Anthropic Ruby SDK method that sends a file to the Claude Files API:

```ruby
require "pathname"

file = client.files.upload(
  file: Anthropic::FilePart.new(Pathname("report.pdf"), content_type: "application/pdf")
)
```

`Pathname` matters here because it is how you point the upload at a location on disk. If you passed the bare string `"report.pdf"`, the SDK would upload those characters as the file's contents instead of opening the file. The snippet assumes SDK 1.64.0 or later, where the Files API is used through `client.files` with no beta header.